**Getting both a reason and a verdict for each RAG answer**

To measure whether a retrieval augmented generation (RAG) pipeline answers correctly, each of its outputs can be checked against a reference answer by a second model that writes out its reasoning and then marks the result:

```xml
<content>
<explanation>...</explanation>
<is_correct>true</is_correct>
</content>
```

The `explanation` element describes how the Generated Answer matches or departs from the Correct Answer, and `is_correct` carries the decision. This is the judging format of the end-to-end evaluation in the Claude Cookbook's "Retrieval augmented generation" guide of July 2, 2024, whose recorded run had Claude 3.5 Sonnet grading.